# Review: a policy meant to disable Claude Code mods

**The change under review.** An administrator wants to keep users' mods, the plugins that run code inside Claude Code, off company machines. The fleet runs Claude Code v2.1.287 or later. The proposal keeps this setting from early access and adds `allowManagedModsOnly` to a project settings file as a backup:

```bash
CLAUDE_CODE_ENABLE_FUNCTION_HOOKS=0
```

**Comment 1: the variable does nothing on these versions.** From v2.1.287 onward, Claude Code disregards `CLAUDE_CODE_ENABLE_FUNCTION_HOOKS` whatever its value. A `0` leaves mods on. Remove it and use `allowManagedModsOnly` as its replacement.

**Comment 2: the backup is in the wrong file.** A project file can't carry this option. Claude Code ignores it there, and likewise in user, local, and `--settings` files. It belongs in managed settings, as an option of the built-in guard, the policy mod that loads ahead of users' mods:

```json
{
  "pluginConfigs": {
    "cc-plugin-sec-default@builtin": {
      "options": {
        "allowManagedModsOnly": true
      }
    }
  }
}
```

The same rule protects the policy: a developer who sets the option in one of those other files leaves the managed value in effect.

**Comment 3: list the mods you still need before shipping.** With the option set, the guard skips its check for a mod that counts as the organization's, and that mod goes on running. Any other mod is treated as a user's and refused. This catches a mod the organization turns on for its members on claude.ai, which is easy to mistake for an approved one. If no mod counts as the organization's, no installed mod runs its hooks.

**Verdict.** Changes requested: drop the variable and move the option into managed settings.